Five model IDs left the Claude API during 2025. On Jul 21 of that year, `claude-2.0`, `claude-2.1` and `claude-3-sonnet-20240229` were withdrawn; they named Claude 2.0, Claude 2.1 and Claude Sonnet 3. Oct 28 brought the retirement of `claude-3-5-sonnet-20240620` and `claude-3-5-sonnet-20241022`, which share the name Claude Sonnet 3.5. Claude Models on Google Cloud (Google managed) and Amazon Bedrock run independent schedules.